**Anthropic Java SDK 2.69.0: model information**

Version 2.69.0 of the Anthropic Java SDK, released on 2026-10-07, extended what the SDK exposes about models. The `/v1/models` endpoint gained lifecycle stage fields and a filter. Model objects gained a `line` field. Model capabilities gained `disabled` among their thinking types, and they gained web search and code execution support.